**What a Team or Enterprise member needs before Claude can control a Mac**

A member of a Team or Enterprise organization who wants Claude to operate desktop apps from the terminal should check two things. The installed Claude Code version has to be at least v2.1.336, and an Owner has to have switched the capability on for the organization. On these plans it is a public beta, while Pro, Max, and Ultra plans also offer it. The capability is computer use in the Claude Code CLI, which needs an interactive session and macOS 14 or newer on every plan.